# Worked example: Claude Science on a shared Linux machine without sudo

Priya uses the Linux version of the Claude Science desktop app, the standalone app that has since closed (Claude Science is now in Claude). She has conda copies of bubblewrap and socat, the sandbox's two dependencies, and no administrator access.

**A new shell.** Typing `claude-science` returns `command not found`, because `~/.local/bin` isn't on her PATH. She adds that folder to PATH in her shell profile and opens a new terminal.

**After an update.** She runs `claude-science update`, and `claude-science serve` then stops with `Sandbox unavailable:` and `bwrap was found on PATH at` her conda path. From version 0.1.71, PATH isn't searched: only the system folders listed in the message, or an approved copy, count. Going back to version 0.1.70 is an option for this error and for the missing-socat error, but if Anthropic requires a later version, Claude doesn't reply on 0.1.70 until she updates. She runs the `claude-science sandbox approve` command that the message printed.

**The second stop.** Next comes `Sandbox unavailable: socat is required for Linux sandbox networking`. She approves her own socat, and the app starts.

**Running, but offline.** Environment setup fails with `Package downloads are being blocked by network policy`, although her network blocks nothing. In `claude-science logs`, a `[sandbox]` line reads `sandboxed commands run without network access`. The sandbox runs socat only from system folders such as `/usr/bin`. It won't use a copy from conda, pixi, a cluster module or a home folder, even an approved one.

**The fix.** She asks the system administrator to install the packages for the whole Ubuntu system:

```bash
sudo apt-get update && sudo apt-get install -y curl bubblewrap socat
```